The trivago MCP server is a hotel and accommodation search service that can be added to Claude from the Claude marketplace. Its Trivago listing sums up the purpose in simple terms: the server "gives AI assistants an efficient way to help users find the right stay at the right price." That description is the listing's own claim about the server.